A developer running a Claude Code version earlier than 2.1.336 still works through the organization's connection, but the `hooks` and `statusLine` settings sent from the Enterprise Admin Console have no effect there: those versions ignore them. Support begins with 2.1.336. An administrator who wants such outdated versions not to start at all closes the gap in the computer's managed settings, where the setting to add is `requiredMinimumVersion`.